**Briefing: Adspirer Social Ads for agencies**

*What it is.* Adspirer Social Ads is an add-on for Claude, listed in the Claude marketplace, that acts as a paid social agent. Its platforms are TikTok Ads and Meta Ads, the latter covering Facebook and Instagram. The listing presents it as an AI performance marketer that behaves like a member of the user's team.

*Who it is for.* The listing says it was built for agencies as well as in-house teams. Several brands and client ad accounts can be managed from one place, and the user changes accounts within the conversation. PPC (pay-per-click) and paid media reporting can be run across an agency's whole book of accounts.

*What it reports.* Reporting is cross-platform and covers seven measures: ROAS (return on ad spend), CPA (cost per acquisition), CPM (cost per thousand impressions), CPC (cost per click), CTR (click-through rate), frequency and spend. Adspirer also analyzes the conversion funnel, following it from impression to purchase.

*Which tools it exposes.* The listing names ten tools:

```
activate_ad_accounts
competitor_ads_research
get_connections_status
get_meta_campaign_performance
get_tool_schema
get_usage_status
meta_ads_read
meta_ads_write
tiktok_ads_read
tiktok_ads_write
```

*Point to note.* Both platforms appear with a read tool and a write tool, which matches the full campaign read and write access that the listing describes. New campaigns begin paused, so a campaign built for a client waits for the user's approval before going live.